**What should the tool send back when the query matches nothing?**

*First time wiring up tool use. Normally my handler returns `search_result` blocks to the Claude Messages API. For an empty lookup I'm stumped.*

Describe the outcome in a plain text block instead of raising an error:

```json
{
  "type": "tool_result",
  "tool_use_id": "toolu_01A09q90qw90lq917835lq9",
  "content": [{ "type": "text", "text": "No results found." }]
}
```

A model such as `claude-opus-5-6` then explains the empty result to the user, and the conversation continues. Handle a failed search the same way, with wording that says what happened. The text block is valid here because this tool result has no `search_result` in it. The ban on mixing block types applies only when at least one search result is present.